**Q: I'd like a human to approve certain browser actions before they happen. Am I right that Anthropic's SDK browser toolset takes that as an option, next to the URL policy?**

Yes. The Anthropic SDK's browser toolset accepts a `confirm` hook, which asks a person before a tool runs. You pass it as the toolset's `confirm` option, in the same place where the URL policy, the rule for which addresses the model may visit, is passed. In the Browser Toolset Quickstart (anthropics/claude-quickstarts), that place is the `run` script, which hands the toolset its example policy. The quickstart's example driver enables no tool that needs a `confirm` hook.